To decide whether a failure on the primary thread ended the agent's scripts, check what it was about. In Claude Managed Agents (beta) with async tools, a problem with a file, a URL, a document, or an image counts there as a stop, unlike the `exhausted` error for such content on a subagent's thread, which ends scripts. A failed model request can be a stop as well. The two causes that the errors page gives for `model_request_failed_error` both qualify on the primary thread, because each is an `exhausted` error from a model request.